Tidying old configuration files, a junior DevOps engineer at a logistics company spots a line that keeps Claude switched off in a Slack workspace. Off feels like the default, so she considers deleting the line.

Deleting it could turn Claude on. With the Anthropic Terraform provider, leaving `enabled` out of the `settings` of an `anthropic_beta_claude_tag_slack_workspace` resource, or removing it later, makes Terraform clear the stored value so that it is inherited. Claude is on when nothing sets `enabled`, so clearing a stored `false` can switch Claude on. Keeping Claude off takes an explicit value:

```terraform
resource "anthropic_beta_claude_tag_slack_workspace" "example_beta_claude_tag_slack_workspace" {
  id = "slws_01Hq8TzW5mKc2YbX7vNd4RfJ"
  settings = {
    enabled = false
  }
}
```

The same applies to a first apply: a workspace connected in claude.ai stores `enabled = false` until Claude Tag is launched there, and omitting the line clears it.